The removal of Claude Sonnet 4.6 took place in two steps on two dates. The model selector in Claude lost Sonnet 4.6 first, as of December 8, 2026, on the Free, Pro, Max, and Ultra plans. The model list in Claude Code followed as of December 17, 2026, on the Pro, Max, and Ultra plans. Neither step affected Team and Enterprise plans or Claude Platform (API).